# Triage note: recurring search and output-file errors in Claude Code

Two Claude Code tool errors call for a different response once they repeat.

## A failed Grep or Glob search

Grep and Glob are the search tools Claude runs, and ripgrep is the search program behind them. When a search fails before returning anything, Claude receives a message starting `The search failed, so this is not a "no matches" result: matches may exist.` Nobody knows yet whether matches exist.

A single occurrence needs no action from you, since the message itself instructs Claude to search again. Once Claude tells you that searches are failing, collect ripgrep's error for a bug report:

1. Start a session from your shell using the same flags as the failing one, and add `--debug-file claude-debug.log`.
2. Repeat the request that triggered the failed search.
3. If the search fails again, locate the line in `claude-debug.log` that contains `rg error (signal=`.
4. Put that line in your report.

## A refused or killed Bash command

Claude Code keeps each Bash command's output in a file under its temp directory and checks that the path still leads to the file it created. A failed check shows up as `task output swap refused`. When the check fails in the middle of a running command, Claude Code halts the command, and the result says:

```text
Command killed: its output file was replaced or could no longer be verified
```

A refusal that repeats points to another process that is replacing, linking, or deleting entries under the temp directory while the session runs. Choose a directory that nothing else manages, set the environment variable `CLAUDE_CODE_TMPDIR` to it, and restart Claude Code.